**Switching connector tool loading in the middle of a conversation**

A Claude conversation that is already underway can switch how its connector tools load. Connectors link Claude to outside services, and tools are the actions they provide. The two choices match the **Connectors in new chats** setting but are relabeled: what that setting calls **Only when a chat needs them** appears as **Load tools when needed**, while **At the start of every chat** appears as **Tools already loaded**. To reach them, select **+** in the message box and look under **Connectors** or **Plugins > Connectors** for **Tool access**.